During a design meeting at a bike-share company, a developer proposes an agent that divides a year of repair tickets among many helper agents and ranks the most common faults. A colleague, just curious, asks whether a job like that leaves nothing stored once it finishes.

The proposal describes dynamic workflows, a beta feature of Claude Managed Agents in which an agent writes a program that runs many agents and combines their results. The colleague's question concerns zero data retention (ZDR). Dynamic workflows are not eligible for ZDR, with one exception: self-hosted Managed Agents under Legacy ZDR. Sessions are stateful resources, and their transcripts persist until you delete them.

The developer's accurate answer is therefore "not eligible for ZDR, unless this is self-hosted Managed Agents under Legacy ZDR." To build it, she enables `workflows` in the agent's `multiagent` block and sends the beta header `managed-agents-2026-04-01`.